**Pairing session: what should the interface do with a denied call?**

Mira and Tomas are building a console for an agent on Claude Managed Agents (beta). Its `bash` tool uses the `auto` permission policy, so the server evaluates each call before it runs.

**Mira:** The agent tried `rm -rf /workspace/reports`, and the stream shows an `agent.tool_use` event with these fields.

```json
{
  "evaluated_permission": "deny",
  "evaluation": {
    "type": "auto",
    "evaluated_permission": {"type": "deny", "reason_code": "high_risk"}
  }
}
```

**Tomas:** So the server evaluated the call as high-risk and denied it. Shall we add an "Approve anyway" button?

**Mira:** It would have nothing to do. A client cannot override that denial.

**Tomas:** Then do we show the session as failed?

**Mira:** No, the session keeps running. The agent gets an error tool result with `is_error` set to `true`. The content follows the pattern `Permission to use {tool_name} has been denied.`

**Tomas:** We could tell users to state plainly that they want the deletion. Text in a `user.message` event counts as intent.

**Mira:** It does, and it can lead the server to allow a call it would otherwise deny. We can't promise that it will, though, because the server evaluates some calls as high-risk no matter who asks.

**Tomas:** I'll print `high_risk` in the banner.

**Mira:** Leave it out. A `reason_code` is for our code to branch on and for audit records, not for display to end users. Pick our own wording based on it. Also handle its absence: under `auto` it appears for `ask` and `deny`, while an allowed call carries only `{"type": "auto", "evaluated_permission": {"type": "allow"}}`.